A longer unfinished block in a stopped Claude response means a larger value to save before continuing the turn. Storage with a size cap, such as a limited column or header, should be avoided for it. That value also takes up room in the follow-up request, adding to the total measured against the request size limit. It is the resumption token used by Resumable Messages, a Claude API beta feature enabled with `resumption-2026-10-08`.